# Decision Guide: Ranking Claude Models for Output-Heavy Jobs

For work that generates long responses from short prompts, such as drafting catalog descriptions, the output rate drives most of a Claude API bill. This ladder orders models by that rate. Prices are USD per million tokens (MTok).

| Output | Base input | Models |
| :-- | :-- | :-- |
| $0.50 | $0.10 | Claude Haiku 5.5, prompts up to 100,000 tokens |
| $2.50 | $0.50 | Claude Haiku 5.5, prompts over 100,000 tokens |
| $5 | $1 | Claude Haiku 4.5 |
| $10 | $2 | Claude Sonnet 5.6, 5.5, 5 |
| $15 | $3 | Claude Sonnet 4.6; retired Sonnet 4.5 and 4 |
| $20 | $4 | Claude Opus 5.6, 5.5 |
| $25 | $5 | Claude Opus 5, 4.8, 4.7, 4.6, 4.5 |
| $40 | $8 | Claude Fable 5.2, Mythos 5.2 |
| $50 | $10 | Claude Fable 5.1, Mythos 5.1, Fable 5, Mythos 5 |
| $75 | $15 | Claude Opus 4.1, Opus 4 (retired except on some cloud platforms) |

**If prompts sometimes grow long,** budget Claude Haiku 5.5 at both tiers, because prompt size changes its output rate as well as its input rate. Claude Haiku 4.5 has a single tier.

**If Claude Sonnet 5 is a candidate,** keep it on the $10 rung. Its launch price was introductory through August 31, 2026, but is now standard, and the $3 / $15 increase set for September 1, 2026 will not happen.

**If a Mythos model is a candidate,** confirm access first, since Mythos models are limited availability.

**If the comparison spans generations,** adjust token counts. Claude 4.7 and later models and Claude Mythos Preview have a newer tokenizer that counts approximately 30% more tokens for the same text than the one in Claude Sonnet 4.6 and earlier models, varying with content and workload shape.